**Postmortem exercise: the Claude Code spend chart that was 100 times too high**

In this practice scenario, a finance dashboard fed by the Claude Code Analytics API showed $113 of `claude-opus-5-6` usage for one record and filed it under the wrong day. The endpoint is `/v1/organizations/usage_report/claude_code`, part of the Admin API. The record, trimmed:

```json
{
  "date": "2025-09-08T00:00:00Z",
  "organization_id": "dc9f6c26-b22c-4831-8d01-0446bada88f1",
  "model_breakdown": [
    {
      "model": "claude-opus-5-6",
      "tokens": {
        "input": 100000,
        "output": 35000,
        "cache_read": 10000,
        "cache_creation": 5000
      },
      "estimated_cost": {"currency": "USD", "amount": 113}
    }
  ]
}
```

**Cause 1: units.** The loader saw `"currency": "USD"` and treated `amount` as dollars. The currency code is always `USD`, but `estimated_cost.amount` is in cents, so 113 means $1.13. The fix divides by 100 for display and labels the figure as an estimate.

**Cause 2: time zones.** `date` is an RFC 3339 timestamp in UTC. The chart converted midnight UTC to a time zone behind UTC and plotted the record on September 7. The fix keeps the UTC date, which matches the request: the required `starting_at` parameter is a UTC date written YYYY-MM-DD, here `2025-09-08`, and it returns that one day only.

**Latent bug found during review.** The loader read only the first element of `model_breakdown`. That array has an entry for every Claude model used, each with its own `model` identifier, `tokens` counts and `estimated_cost`. A record that spans two models has two amounts, and the record's cost is their sum.

**Follow-up.** Rows now store `organization_id`, the organization's UUID, beside the UTC date.